**Q: Where do I actually create a Zoom app, and who do I ask when I get stuck?**

According to `build-zoom-team-chat-app`, the Team Chat skill of the partner-built Zoom plugin in Anthropic's knowledge-work-plugins repository, apps are created and managed in the Zoom App Marketplace at https://marketplace.zoom.us/.

For help, the skill separates two Zoom sites. The Developer Forum, at https://devforum.zoom.us/, is where developers ask questions. Developer Support, at https://devsupport.zoom.us, is the official support channel. The skill also lists GitHub Discussions, linked to https://github.com/zoom, for community support. A developer building a first Zoom chatbot would create the app in the Marketplace, post questions on the forum, and turn to devsupport.zoom.us for official help.